Addepar MCP is Addepar's MCP (Model Context Protocol) connector, listed on the Claude marketplace with the tagline "Bring Addepar portfolio intelligence into Claude." It brings portfolio data and intelligence from Addepar into Claude. Investment professionals who use the connector can ask questions in plain language, and the answers they receive are grounded in their own firm's Addepar data.